**Q: I'm reviewing a pull request that moves our UI-testing agent to Claude Sonnet 5.6. It only swaps the computer use tool for `computer_toolset_20260801`. Is that complete?**

Not yet. The swap is necessary, since Claude Sonnet 5.6 returns a 400 error for earlier computer use versions, but check all three steps before approving:

1. The toolset replaces the old tool, and the old tool's beta header is gone.
2. The request and the agent loop are updated. Claude Sonnet 5.6 can send several actions in one turn with the toolset, so a loop that assumes a single action needs rework.
3. No `fine-grained-tool-streaming-2025-05-14` beta header remains, because it causes a 400 error alongside the toolset. User-defined tools that need that behavior get `eager_input_streaming: true` instead.